**Counting artifacts from a group whose membership changed mid-day**

A user who belonged to an RBAC (role-based access control) group for only part of a UTC day still counts toward that group when the Claude API's Get Artifact Activity endpoint (`/v1/organizations/analytics/artifacts`) is scoped to it. This rule is called time-of-usage attribution. The group can be identified by its bare UUID or by the tagged `rbac_group_...` id found in analytics responses and in the spend-limits API. Either form goes into `filter[]` as `rbac_group_id:{id}`.